Remote control, a connection method set up by running one command on the machine, lets Claude Science use all of a computer's cores and memory, use its GPU, or read large files from your folders. It applies to an Apple silicon Mac or a Linux computer. Code then runs in a sandbox instead of a virtual machine, and the sandbox limits which files and sites the code can reach. On Linux, answer yes when setup asks about an NVIDIA GPU. A Mac's GPU needs extra setup.